Enterprise Frontier Safeguards (EFS) access on Amazon Bedrock depends on ongoing upkeep by the platform that serves Claude to its end customers. The platform tracks each end customer's approval status and uses Anthropic's newest eligibility list for new end customers. If a key or bucket becomes unavailable, access to it should be restored within 24 hours. Past that point, the end customers who use that bucket and key can lose access to the models that EFS covers.